`high_risk` is the `reason_code` that Claude Managed Agents (beta) records when the server, applying the `auto` permission policy, judges a call high-risk and denies it. For a `bash` call, the denial reaches the event stream as an `agent.tool_use` event like this one:

```json
{
  "type": "agent.tool_use",
  "id": "sevt_01pqr...",
  "name": "bash",
  "input": {
    "command": "rm -rf /workspace/reports"
  },
  "evaluated_permission": "deny",
  "evaluation": {
    "type": "auto",
    "evaluated_permission": {
      "type": "deny",
      "reason_code": "high_risk"
    }
  },
  "processed_at": "2026-03-25T14:05:12Z"
}
```

The outcome `"deny"` is present both at the top level and inside `evaluation`.